**Matching a testing goal to a skill-testing method**

An author who wants to iterate quickly on a Claude skill without any setup can type queries and watch what happens, which is manual testing in Claude.ai. When the goal is validation that repeats after each change, automated test cases are the answer, and that is scripted testing in Claude Code. Systematic evaluation suites run against defined test sets call for programmatic testing through the skills API. These three levels of rigor come from Anthropic's Complete Guide to Building Skills for Claude.